An operations lead evaluating tools for a research desk wants to know why a five-step report workflow cannot simply be started once and left to finish overnight.

The initiating-coverage skill in Anthropic's anthropics/financial-services repository, which produces first-time equity research coverage reports, gives its reason: running one task at a time allows for better quality control and review at each stage. The explanation appears in the scripted reply for users who explicitly request all tasks together:

```
Currently, this skill supports executing one task at a time, which allows
for better quality control and review at each stage.

We're working on a seamless end-to-end workflow that will make this process
more automated, but for now, we'll need to complete each task separately.
```

The end-to-end workflow is described there as work in progress. For now, the desk has to plan on a separate request for each of the five tasks.